**Does the Claude Managed Agents event stream contain only what the agent and server produce, or my own input too? I want to rebuild a full history from it.**

Your input is echoed on the stream as well. Six client-sent types come back: `user.message`, `user.interrupt`, `user.tool_confirmation`, `user.tool_result`, `user.custom_tool_result` and `user.define_outcome`.

Two cases produce no echo, so a history built only from the stream will lack them. The first is a `user.tool_confirmation` aimed at a tool call that had already closed before the confirmation got there. The second is a `user.interrupt` sent while the session is paused at its budget, which is accepted, ignored and never shown. If you need a record of those attempts, log them in your own code at the moment you send them.